**Q: Can my Mythos Preview prototype keep its thinking budget when we move to Google Cloud or Foundry?**

*I built it against Anthropic's Messages API with `thinking.type: "enabled"` and assumed cloud platforms mirror that support.*

They don't mirror it for this model. Extended thinking, the legacy mode that takes a `budget_tokens` value, is listed for Claude Mythos Preview only on the Claude API's Messages API. It has no listing for Mythos Preview on Claude Models on Google Cloud, either Microsoft Foundry hosting, either Amazon Bedrock variant, or Claude Platform on AWS.

To keep both the model and the budget, stay on the Claude API. To keep a budget after the move, Claude Haiku 4.5 is available on all of those platforms, and Claude Opus 4.5 is available on Google Cloud and Anthropic-hosted Foundry.